`max` is the highest level of Claude Platform's effort parameter, the control for token spending. It gives absolute maximum capability, and the output token limit is its only constraint on spending. Typical uses are tasks that call for the deepest possible reasoning and the most thorough analysis. One step down, `xhigh` provides extended capability for long-horizon work, such as agentic and coding tasks that run over 30 minutes with token budgets in the millions. Both levels are available on most models that support effort, and a model's own recommendations override this general guide.